Someone who wants to look for a rental car while working in Claude can do so with a plugin from the Claude marketplace on claude.com. The cars it searches come from a community of hosts who make up Turo's inventory, and the plugin carries the company's name, Turo. Its marketplace page has an "Add to Claude" link and says users can find "any car you want, wherever you want it."